**Three of my agents use three different MCP servers. Do I attach a vault to each agent?**

Vaults attach to the session, not to agents. In a Claude Managed Agents (beta) multiagent session, each agent declares its own MCP servers, but vault credentials are session-scoped: the `vault_ids` you pass when creating the session apply to every thread, where a thread is one agent's isolated event stream. So take stock of every MCP server used across all the agents, and include a vault credential for each one. In Python the vaults go in like this:

```python
session = client.beta.sessions.create(
    agent=lead_agent.id,
    environment_id=environment.id,
    vault_ids=[vault.id],
)
```

For your setup, that means credentials covering all three servers.